**`ANTHROPIC_API_KEY`, `ANTHROPIC_AUTH_TOKEN` and `ant auth login` in Ruby**

`ANTHROPIC_API_KEY`, `ANTHROPIC_AUTH_TOKEN` and an `ant auth login` profile are the places from which the Anthropic Ruby client resolves credentials when it is built with no arguments, as in code for Claude Managed Agents. The third option has a limit: through at least version 2.22.0 of the `anthropic` gem, the client never renews an `ant auth login` sign-in.

```ruby
require "anthropic"

client = Anthropic::Client.new
```